**From platform tag to build runner in `claude-agent-sdk`**

A platform tag, the label that says which system a wheel is built for, can be traced back to the runner that produced it. A `win_amd64` wheel comes from `windows-latest`. On macOS, `macosx_11_0_arm64` comes from `macos-latest` and `macosx_11_0_x86_64` from `macos-15-intel`. On Linux, `manylinux_2_17_x86_64` is built on `ubuntu-latest`, while `manylinux_2_17_aarch64` is built on `ubuntu-24.04-arm`. These five pairs make up the wheel targets of the Claude Agent SDK for Python.